A vinyl record shop's online catalog gets its album blurbs from a scheduled job that calls the Claude API with a legacy workspace key, a type that acts as no one. The developer has settled on a service account key as the successor, since the job is shared, unattended and has no identity provider. She blocks out an hour to make the key herself.

The plan needs a second person. When the replacement is a service account key, the developer asks an organization admin to create it. Her message should state the scope, which is the old key's workspace unless the job needs more than one. If no suitable service account exists, the admin creates one in the Claude Console and adds it to the workspace.

After that, she deploys the key, disables the workspace key, confirms that blurbs still generate, and deletes the old key.